A backend developer at a travel agency sorts search results from highest score to lowest and passes the top passage to Claude. The answers keep citing irrelevant text, and he notices that the best passage always has the smallest number.

His vector database, the store that searches embeddings (text converted into vectors of numbers) in his retrieval-augmented generation (RAG) pipeline, is reporting cosine distance. The term appears often in vector database documentation and is calculated as:

```
cosine distance = 1 - cosine similarity
```

This flips the scale of cosine similarity, where larger values mean more alike. For cosine distance, 0.0 is very similar, 1.0 is perpendicular, and 2.0 is completely opposite. A passage with a cosine similarity of 0.983 has a distance of 0.017. The developer should pick the passage with the lowest distance when building the prompt for Claude.